**I approved a sandbox path prompt in Claude Code yesterday and it's asking again today. Shouldn't approval be permanent?**

By default it isn't. When you approve a path listed in `sandbox.filesystem.ask`, the Claude Code setting (v2.1.354 or later) for paths that sandboxed commands need your consent to use, the approval holds for the current session. A new session starts without it.

To make it stick, pick **always** in the permission prompt if that choice is offered. Claude Code then saves an allow rule, and you can remove that rule later in `/permissions`. An entry written with `"yesLasts": "session"` doesn't offer the choice to save, so for such a path your approval ends with the session.